One deployment can carry both the new model ID and the prompt or tool revisions when an application moves to Claude Sonnet 5.6 from Claude Haiku 4.5, Sonnet 4, Sonnet 4.5, Sonnet 4.6 or Sonnet 5. Before shipping it, look at what the existing Messages API conversations contain. Some need an extra step, which is dropping the thinking blocks that fail because content ahead of them changed. The conversations affected are those already holding blocks from a model with preserved thinking.